The model dropdown in an interactive-fiction editor lists several Fable and Mythos versions, all reached through Amazon Bedrock's `bedrock-runtime` endpoint. Its developer wants a running caption during Claude's reasoning and must decide which dropdown entries get it.

The caption comes from thinking titles, short status lines streamed while Claude thinks. On `bedrock-runtime`, the Messages API offers them in beta for these Fable and Mythos models:

- Claude Fable 5.2, Claude Fable 5.1, and Claude Fable 5
- Claude Mythos 5.2 and Claude Mythos 5.1

Claude Mythos 5 and Claude Mythos Preview do not appear on that endpoint's list, so the editor should not count on titles for them there. For the five listed models, it streams the request, sets `thinking.display` to `"titles"`, and includes the `thinking-display-titles-2026-12-01` beta header.